**Handover note to the new gateway owner**

You're inheriting the model gateway that our self-hosted Claude Managed Agents server uses for its model calls. Here are the shortcuts that tempt people when tickets come in, and what to do instead.

*"Nothing works, so disable streaming."* When every turn fails, confirm the gateway's address and credential before anything else. Next, open the gateway's own log. A log entry refusing part of the request means that the gateway has to be changed to meet the model gateway requirements.

*"Long replies fail, so disable streaming."* On a streaming server, a gateway that buffers (holds the reply instead of forwarding it as it arrives) can break long replies. The first choice is to turn buffering off in the gateway. Streaming stays on unless that proves impossible.

*"Long replies fail, so it must be buffering."* Check whether the server streams at all. With the `gateway` provider and `inference.gateway.streaming` off, it doesn't, and the repair is longer read timeouts. Set them on the gateway and on its proxies too, equal to `limits.model_call_timeout` (20 minutes by default).

Disabling streaming does have its place, as the fallback in two situations:

| Gateway behavior you can't change | What users report |
|---|---|
| It refuses streamed calls | All turns fail |
| It buffers replies | Long replies fail, short ones succeed |

In either row, first make sure that the gateway really can't be fixed: ask whether it can accept streamed calls or whether buffering can be switched off.